Approval requests pile up in a table in a catering company's menu-costing app, and a background job is supposed to answer them after the agent finishes. The agent never finishes, and follow-up notes from the chef go nowhere.

That design deadlocks in Claude Managed Agents, where Anthropic hosts the agent and each run, called a session, reports its activity on an event stream. A tool-use event whose `evaluated_permission` is `ask` means that the call is paused for the client's answer. The pause has no time limit: the call waits indefinitely. Without async tools, it also blocks new messages, which explains the stuck notes.

The answering therefore moves into the event loop. For every tool-use event, the app checks `evaluated_permission`, and when the value is `ask` it replies with a `user.tool_confirmation` event as that event arrives, not in a batch afterwards.